A QA analyst has been told the deployment is finished and wants quick proof that starting an agent session really produces a container.

The Daytona demo in anthropics/claude-quickstarts is tested by creating a session with the `ant` CLI. From the `daytona` directory, he reads the agent and environment IDs from the lockfile and sends a first `user.message` event:

```sh
lock=../webhook-demo/claude-lock.json
agent=$(jq -r '.resources["./agents/webhook-demo.md"].id' "$lock")
environment=$(jq -r '.resources["./environments/webhook-demo.yaml"].id' "$lock")
ant beta:sessions create --agent "$agent" --environment-id "$environment" \
  --initial-event '{type: user.message, content: [{type: text, text: "Which tools do you have? Try each one."}]}'
```

He then watches the uvicorn process serving `daytona_webhook.py`. A working setup prints a line of this form, showing the work item, the session and its new Daytona sandbox:

```
[webhook] work=... session=... sandbox=... (created)
```